An accountant connecting a client's exchange to Tres Finance notices that one of the "required fields" holds a web address, and she asks what she is supposed to type there. She types nothing. According to the tres-wallets-upload skill in the TRES Finance plugin for Claude Code, some entries returned by the TRES `exchangeRequiredFields` query are not credentials at all.

The test is the `mapping` attribute, which normally holds the key for a credential, such as `platform_keys.api_key`. When `mapping` starts with `https://`, the field is an integration guide link rather than a credential input. The skill tells Claude to skip that field as an input and show it as a clickable link instead. The rule appears in step EX-2, where the fields are fetched and the remaining ones stored, and again in step EX-3, where credentials are collected.